The only in-house lawyer at a robotics startup receives a steady stream of non-disclosure agreements and vendor contracts, along with the same routine questions from colleagues. Her documents sit in Box, and requests arrive in Slack. She wants Claude set up for that kind of work.

Anthropic's legal plugin, one of 11 in the anthropics/knowledge-work-plugins repository, reviews contracts, triages NDAs, navigates compliance, assesses risk, preps for meetings and drafts templated responses. It has connectors, which wire Claude to external tools via MCP servers, for Slack, Box, Egnyte, Jira and Microsoft 365.

The plugin is built for Claude Cowork, where she installs it from claude.com/plugins, and is also compatible with Claude Code. Anthropic describes the plugins as generic starting points that become much more useful when customized, so she can adjust the skill instructions to reflect how her company actually works.